"What should go in the update I send on the first of the month?" a newly promoted marketing manager at a furniture retailer asks. His predecessor left no example behind.

Anthropic's marketing plugin includes a performance-report skill, run with `/performance-report`, whose monthly marketing report template is its standard stakeholder report. It has seven parts, in this order:

1. An executive summary of 3-5 sentences.
2. A key metrics dashboard, laid out as a table with month-over-month (MoM) and target comparison.
3. A channel-by-channel performance summary.
4. Campaign highlights and results.
5. What worked and what did not, with hypotheses.
6. Recommendations and next month's priorities.
7. Budget spend vs. plan.

For the fifth part, the manager lists the wins and misses and also offers a possible explanation for them, since the template calls for hypotheses there.